The Python SDK's beta messages client, `client.beta.messages`, sends Claude API requests that a customer pays for under Linked billing (beta):

```python
client = anthropic.Anthropic()

message = client.beta.messages.create(
    model="claude-opus-5-6",
    max_tokens=1024,
    messages=[{"role": "user", "content": "Hello, Claude"}],
    betas=["user-profiles-billing-2026-10-01"],
    user_profile_id="uprof_01HV9Z",
    billing_policy={"type": "billing_policy", "bill_to": "user_profile"},
)
```

Here `uprof_01HV9Z` stands for the user profile that holds the customer's connection. Check that ID, since another linked customer's profile would be billed with no error. Running the call against a test customer, a second organization of your own, costs that organization real money, as it would any customer.